A newly appointed board member at a private-equity-owned retailer wants to know what he should expect to see roughly three months after the deal closed. The value-creation-plan skill in the private-equity plugin of Anthropic's anthropics/financial-services repository answers this in the last phase of its 100-day post-close plan. Days 61-100 are titled "Execute & Measure" and contain four items: first results from quick-win initiatives, the first board meeting with operating metrics, a progress report on each value creation lever, and adjusting the plan based on early learnings. Quick wins are the early moves from Days 1-30, such as pricing and obvious cost cuts. A value creation lever is one of the plan's revenue growth, margin expansion or strategic moves. In a plan Claude drafts with this skill, the director's first meeting falls within this window and comes with operating metrics.